`self-hosted-llm-serving` is a skill in the AWS Startups Solution Architecture plugin, which appears in the Claude marketplace. It is meant for a startup deciding whether to serve an open-weight or fine-tuned LLM (large language model) online. The description sets two conditions on that startup: it pays for every GPU replica from a fixed cost ceiling, and it cannot commit to capacity for years.